When only a single local session is wanted instead of a full listing, the Claude Compliance API fetches it by ID. The caller appends the session's identifier to the local sessions path, filling the placeholder `{local_session_id}`, and sends the request with the GET method. Anthropic's API reference calls this operation "Retrieve a local session", and its full form is:

```
GET /v1/compliance/apps/sessions/local/{local_session_id}
```